A paralegal at a mid-sized firm dreads setup forms where "one question" turns out to hide five more and runs off the bottom of the screen. Will configuring a litigation assistant feel the same?

The litigation-legal plugin (GitHub repository anthropics/claude-for-legal) sets a batch limit in its `cold-start-interview` skill, the interview that builds a user's practice profile. The rule "Never ask more than 2-3 questions in one turn" means 2-3 answerable prompts, and subparts count. One question with 5 subparts is therefore 5 questions, which is over the limit. The test the skill gives Claude is whether the user can answer without scrolling: if the questions do not fit on one screen, there are too many. Where possible, the skill prefers structured tap-through questions, because those require neither scrolling nor typing.